**Script review: a nightly `ant` wrapper that uses a service account key file**

An operations engineer submitted the environment block below for a scheduled script. The script runs the `ant` CLI against Claude Models on Google Cloud (Anthropic managed) on a host that holds a service account key file.

```bash
export ANTHROPIC_PROFILE=nightly
export ANTHROPIC_ORGANIZATION_ID=my-org-id
export ANTHROPIC_WORKSPACE_ID=my-workspace-id
export ANTHROPIC_GOOGLE_CLOUD_PROJECT=my-project-id
```

**Lines 1 and 2.** Delete both. A configuration profile, whether named by `ANTHROPIC_PROFILE` or `--profile`, can be used instead of the Google Cloud settings. `ANTHROPIC_ORGANIZATION_ID` is one of Anthropic's federation variables and carries the same risk, as do `ANTHROPIC_FEDERATION_RULE_ID`, `ANTHROPIC_SERVICE_ACCOUNT_ID`, `ANTHROPIC_IDENTITY_TOKEN` and `ANTHROPIC_IDENTITY_TOKEN_FILE`. API keys and authentication tokens must be absent too.

**Line 3.** This is the wrong workspace variable. Its value goes out as an `anthropic-workspace-id` header, which requests to this offering must not carry. The `--workspace-id` flag has the same effect. Use `ANTHROPIC_GOOGLE_CLOUD_WORKSPACE_ID` or `--google-cloud-workspace-id`.

**Missing line.** Nothing refers to the key file. For this offering, `ant` always takes its token from Application Default Credentials (ADC), and it accepts no token provider, credentials object or skip-authentication setting. ADC finds a key file through `GOOGLE_APPLICATION_CREDENTIALS`. An SDK program on the same host would use that variable as well, because the SDK client defines no credential variable of its own.

Revised block:

```bash
export GOOGLE_APPLICATION_CREDENTIALS=/path/to/key.json
export ANTHROPIC_GOOGLE_CLOUD_PROJECT=my-project-id
export ANTHROPIC_GOOGLE_CLOUD_WORKSPACE_ID=my-workspace-id
```